Arca Life Sciences, which the Claude marketplace lists as Arca FDA, Trials & PubMed, includes drug safety and pharmacovigilance among its subject areas. Here it covers adverse events, including FAERS, VAERS and MAUDE, along with vaccine adverse events. Drug recalls, device recalls and post-market surveillance belong to the same area. The plugin can search these records but cannot file reports.